A multiplayer game uses Claude Platform on AWS in several regions. To gather the cases that Anthropic sends for review, a developer drafts a loop that visits each region's address in turn and attaches a workspace identifier to every request.

The loop is unnecessary. On Claude Platform on AWS, the Safety Cases API (beta, part of the Compliance API) works from any region's base URL, because each one returns the Safety Cases of every region. He can pick one and drop the rest.

Requests authenticate with AWS credentials, and they don't need the `anthropic-workspace-id` header. When he adapts code written for the Claude API, which sends Claude API credentials to `https://api.anthropic.com`, he swaps in his AWS credentials and the chosen regional base URL. The path for listing cases is `/v1/compliance/review/cases`, and each request sends the `anthropic-version` header.